**A valid sign-in that arrives without credentials**

Ravi registered `https://example.com/mcp` as the connector URL for his fitness-log MCP server. His hosting setup forwards all traffic from `example.com` to `www.example.com`. Connecting in Claude ends with "Authorization with the MCP server failed," and his server logs a request carrying no credentials.

The forwarding is responsible. When a registered MCP URL answers with a `301`, `302`, `307`, or `308` redirect to a different host, Claude drops the `Authorization` header on the redirect, which is standard HTTP client security behavior. The target host receives an unauthenticated request and returns `401`, so the connection fails with that authorization message.

Apex-to-`www.` forwarding like Ravi's is one trigger; region routing and vanity-domain-to-CDN redirects are others. He fixes it by registering the URL the server actually listens on, here the `www.example.com` address, instead of one that redirects to it.